The `tres-data-collection-commit` skill, part of the TRES Finance plugin for Claude Code, triggers commits but does not cancel them. A commit is the Tres Finance job that collects on-chain data for wallets, and cancelling one that is already running is out of scope for this skill. When a user asks for cancellation, the skill tells Claude to mention that `killCommits` exists and to offer a handoff to another skill or to the TRES UI.